The head of growth at a stationery brand reports three different things to her board: business leads from LinkedIn, completed checkouts from Pinterest and swipes from Snapchat. She asks whether one Claude plugin knows the measures particular to each network.

In the Windsor.ai for Social Ads plugin, each of these platforms has a skill of its own for analyzing and managing its ads through Windsor.ai, and each skill names the metrics it covers:

- `linkedin-ads` covers metrics such as spend, impressions, clicks, CTR, CPC, conversions and leads.
- `pinterest-ads` covers metrics such as CPM, reach, frequency, conversions and checkouts.
- `snapchat-ads` covers metrics such as swipes, swipe-up rate, video views and purchases.

Her lead count falls under `linkedin-ads`, her checkout figure under `pinterest-ads` and her swipe numbers under `snapchat-ads`. Each skill is meant for use when she asks about that platform's performance.